**Glossary: the three tokens in an Okta-federated call to the Claude API**

Workload Identity Federation (WIF) lets a workload trade a token from an identity provider for a short-lived Anthropic credential. With Okta, three different tokens take part, and two of them arrive in a field called `access_token`.

**Client assertion.** An RFC 7523 JWT that the workload signs with its Okta app's private key. It goes to Okta as part of the token request.

**Identity token.** The JWT that Okta issues to the service application. AWS, Google Cloud and Kubernetes are platform-native providers that place a token in the runtime through a projected file or a local metadata endpoint. Okta has no such delivery, so the workload calls Okta's token endpoint itself and hands the result to the Anthropic SDK. In Python, a function such as `fetch_okta_token() -> str` sends the request with `httpx2.post(...)` and ends with these two lines:

```python
response.raise_for_status()
return response.json()["access_token"]
```

The `access_token` read here is Okta's. It is the input to the exchange with Anthropic, not its result.

**Anthropic access token.** The short-lived credential that the exchange returns. A successful exchange yields an `access_token` that starts with `sk-ant-oat01-` and an `expires_in` value counted in seconds.

**Token provider.** The function that supplies identity tokens, passed to the Python SDK as `identity_token_provider`. Where an SDK's option takes a provider, the SDK calls it whenever the Anthropic access token nears expiry. Each call should produce a fresh Okta token, so the provider should not hold on to one indefinitely.